**Build variance sounds like a theoretical worry to me. Has it ever been big enough to ruin an eval tuning run?**

It has. Build variance arises when the prompt you are tuning in a Claude-powered app generates an artifact and the eval scores reads against that artifact. In one hillclimb (an iterative edit-and-re-run loop on a fixed eval), three builds from the same unchanged prompt spanned about 7 points, while rescore noise on the train mean was near ±1.4. Every edit in that climb had been compared against a single baseline build. As a result, the loop could not tell any of the edits from the default prompt. Rebuilding the baseline two or three times before round 1 exposes this kind of spread.